Before agreeing to let a loop tune a Claude-powered app on a fixed eval, a user benefits from four answers. What happens in a round? In one example, a fresh analyzer proposes a single change from the training-case transcripts, followed by applying it, rerunning the full set and posting a status table. Which edits justify a round? Which levers get tried first? How long does it go on? That example caps the loop at 8 rounds. A few sentences covering these points make up the approach paragraph of an eval hill-climbing plan.